**We have two AWS accounts calling Claude on Amazon Bedrock, and we want Enterprise Frontier Safeguards on only one. Do both get set up the same way for user profiles?**

Both need a link, but they take different routes. Any AWS account that sends user profile IDs to Amazon Bedrock has to be linked first to the Anthropic organization that creates your user profiles.

For the account that needs Enterprise Frontier Safeguards, always start the link from AWS, and ask your Anthropic account team how to do it. The same rule applies to an account that needs zero data retention (ZDR). The other account, which needs neither, is linked from the Verification Portal. Afterward, let your account team know which accounts you linked. Choose the organization with care, since you can't unlink an account yourself.